**Our company manages its Anthropic organization in the Enterprise Admin Console. Can I sign in to Claude Code with that, or do I have to configure the cloud provider by hand?**

You can sign in. Version 2.1.330 of Claude Code added support for organizations managed in Anthropic's Enterprise Admin Console. The step on your side is the login command:

```bash
claude auth login
```

Once that login completes, Claude Code does two things: it applies the settings your organization has defined, and it uses the organization's cloud provider or gateway. So the provider or gateway comes from the organization after you authenticate. Check that your installation is at 2.1.330 or later, since that is the release where this sign-in first appeared.